A single command, run successfully by an agent in a new session, is the signal to let clients back in after you roll self-hosted Claude Managed Agents back by redeploying the previous release. Get any port-forward and the workers you stopped running before that test. Should the agent be unable to run the command, or should a prior rollback step have gone wrong, turn to troubleshooting the deployment. This test is the rollback's result check.